`POST /v1/deployments/{deployment_id}/unpause`, known as UnpauseDeployment, reverses a pause on a Claude Managed Agents (beta) scheduled deployment, which is an agent set to run on a recurring cron schedule. After the call, the schedule picks up at the next occurrence. There is no backfill: any occurrences that fell inside the paused period are not run afterward, so they never produce sessions.